Two colleagues at an architecture studio want to reach the same agents. One works in Claude Code on her laptop, and the other only uses claude.ai in a browser. They wonder whether one setup covers them both.

With the TypeScript MCP server for Claude Managed Agents (`managed-agents/mcp-server-typescript` in anthropics/claude-quickstarts), the client decides the transport. Claude Desktop and Claude Code connect over stdio to a local process, and the entrypoint is `src/server.ts`. claude.ai connects as a custom connector over Streamable HTTP, which takes a deployed URL and a bearer token, and the entrypoint is `src/server-http.ts`.

So the laptop user runs the server locally, while the browser user needs it deployed. Both get the same nine tools, since the handlers are shared. Before deploying, they should know that the bearer token can list, read and run every agent in the workspace unless they narrow it.